`ANTHROPIC_API_KEY` or `ANTHROPIC_AUTH_TOKEN` supplies the chat credentials for the examples in Anthropic's anthropics/commerce-agents repository, and `demo_common/host.py` reads them. The environment wins over `<vertical>/.env`, which in turn wins over the repo-root `.env`. Left unset, the client credential chain is used. A related variable, `COMMERCE_DEMO_AUTH`, is unset by default. Giving it the value `sdk` skips the `.env` files and clears the key variables so that the client's credential chain applies, and `run_demo.py --federated` sets it.

```bash
COMMERCE_DEMO_AUTH=sdk
```